A technical writing lead, Amara, wants Claude's sessions to read pages on her team's site but not submit anything to it. She asks the organization's administrator for a single command that does this.

A Bundle Domain fits: it is a network rule covering the sessions that can use a Bundle, created through the Claude API's beta Claude Tag endpoints.

```bash
curl https://api.anthropic.com/v1/organizations/claude_tag/bundles/$BUNDLE_ID/domains \
    -H 'Content-Type: application/json' \
    -H 'anthropic-version: 2026-10-21' \
    -H 'anthropic-beta: experimental-claude-tag-2026-10-21' \
    -H "Authorization: Bearer $ANTHROPIC_API_KEY" \
    -d '{"action": {"type": "allow"}, "match": {"hosts": ["example.com"]}}'
```

Because the body sends no `methods` or `ports`, this allow covers only `GET`, `HEAD`, and `OPTIONS` on port 443. Allowing a named host also stops other methods that only the environment allowed. In an Anthropic-hosted environment, the rule does not apply to Claude's fetch tool or to API requests and Git operations on GitHub.